Lower spend that held up, an average score indistinguishable from baseline once noise was allowed for, and more variation between runs than the baseline showed: all three described the winning configuration of one measured move from an older Claude model to a newer one on a frontier-hard eval. The added variation surfaced when fresh repeats of the unchanged winner included a 6 of 20 between two scores of 11. Stated together, those three findings made up the migration's honest verdict.